KitScout is a plugin listed on the Claude Marketplace at claude.com/marketplace/plugins/kitscout. Its listing describes a tool that acts before a user builds something new. At that stage, the listing says, KitScout researches first and weighs every route, and one of the routes it considers is not building at all. The questions it puts to the user are limited, according to the listing, to what the user alone knows.